`dv360-brand-suitability` is an audit skill in Display & Video 360 Skills - Automations.app, a Claude marketplace plugin for Google Display & Video 360 (DV360). According to the plugin's listing, it audits DV360 brand suitability, inventory restrictions, exclusions and measurement coverage. The listing attaches a condition to this audit: the skill carries it out without changing targeting.